**Detecting a failed mount, copy or working directory on Bedrock**

When a mount or copy fails, or a `working_directory` cannot be created, in a Managed Agents session on Amazon Bedrock with an `s3_mount` or `s3_object` resource, the Send Events request still succeeds even if the sandbox does not start. The beta API surfaces these problems through events instead. A client learns of them, and possibly of other causes, from `session.error` events.